Update User and Remove User are beta Organization endpoints in the Claude API that act on a single member, identified by `user_id`. They share a path and differ by HTTP method. Update User, a `POST`, changes the member's organization role. Remove User, a `DELETE`, takes the member out of the organization.

```
POST   /v1/organizations/users/{user_id}
DELETE /v1/organizations/users/{user_id}
```